The Binder Gauntlet back-tests page, in Anthropic's life-sciences repository, says its screen's antibody misses against PD-L1 look like docking misses, not folding misses. The missed single-chain Fvs had about the chain confidence of the recognised ones: binder pLDDT 0.86–0.89 against 0.89–0.91 in the fast ESMFold2 configuration. That value is a chain average dominated by framework β-sheet and silent about the loops. The single-domain antibody KN035 was lower, at 0.77–0.79 (0.50–0.64 on Protenix). The missed binders were simply not placed on PD-L1: best-seed ipTM was 0.19–0.69 across programs, and interface confidence by ipSAE never exceeded 0.28.